A quality lead at a utility's contact center once checked work by reading a handful of staff emails each week. Agents now send hundreds of thousands of messages, and her old method no longer covers them.

Curative, the employer health insurer that built the provider-contracting agent Gwen on Claude, gives a three-part best practice for auditing at that volume. First, log everything. Second, put a judge agent on every outbound message. Third, have Claude Code sample the runs.

At Curative, the judge runs on Haiku and reads every communication before it is sent. A blocked message comes back with the reason, so Gwen can rewrite it and try again. For the sampling step, CEO Fred Turner gives Claude Code the same prompt every few days: sample the last 10,000 runs, flag anything weird, and open a PR, a proposed code change, to fix it.